**Three deliverables from one proposal**

A nonprofit's grant writer has finished a proposal with Claude. The director now wants slides for donors and a single-page handout, and she expects to retype everything twice.

She doesn't have to. Claude Docs (living documents), Claude Slides (presentations) and Claude Design (visual work such as one-pagers) work together in one conversation, and any of them can be made from another. With the proposal open as a doc, she says, "turn this doc into a deck." Then she says, "make a one-pager from this deck."

These are paid-plan features, and they are available only if her plan has the design, deck and doc experiences turned on. On Team and Enterprise plans, her admin must have turned them on too, so that is worth checking if the options are missing.